**Icon variants in an MCP Bundle**

Icon variants let an MCP Bundle (`.mcpb`), a local MCP server packaged for Claude Desktop, supply more than one icon image. A developer can provide variants for different sizes and for light and dark themes. The syntax for declaring variants, together with best practices, is covered under icons in the MCPB Manifest Spec, which defines the schema of the bundle's `manifest.json`.